**First steps for handing audit documents to Claude**

Kwame is a finance controller who has just been put in charge of gathering documents for his company's SOC 2 audit. Most of them are in one folder on his computer, and he wants to know how to get them in front of Claude.

Audit document prep with Claude Cowork begins in the desktop app:

1. Download Claude Desktop and start a new task.
2. Either give Claude access to the folder containing the audit documents, or use the + button to add individual files.
3. Include the audit scope or control framework so that Claude can categorize the documents against it.

Folder access suits Kwame's main collection, since Claude can read everything inside, including PDFs, Word docs, spreadsheets and scans. If he wanted Claude to look at only a few contracts, the + button would let him add those files individually.